Files API usage depends on which Claude Platform product consumes the file. In the Messages API, the uploaded file's `file_id` goes inside a content block of type `document`, `image` or `container_upload`. Managed Agents offers two other routes: the file can be mounted in the session's sandbox, or its `file_id` can be referred to in a `user.message` event. The upload step produces the `file_id` that these references use.